**How to serve `file://` resources from an MCP server**

These steps follow Model Context Protocol (MCP) specification version 2026-07-28. They cover a server that exposes resources, meaning URI-identified data offered to clients as model context, under the `file://` scheme.

1. **Check that the data behaves like a filesystem.** That behavior is what `file://` identifies. No physical disk has to stand behind it, so a tree of folders and documents that the server assembles from another store still qualifies.

2. **Label non-regular files if it helps.** Directories have no standard MIME type. A server MAY fill the gap with an XDG MIME type such as `inode/directory`:

```json
{
  "uri": "file:///project/src",
  "name": "src",
  "mimeType": "inode/directory"
}
```

3. **Validate every URI.** Servers MUST validate all resource URIs, whichever scheme they use.

4. **Sanitize paths.** When serving `file://` resources, a server MUST sanitize file paths to prevent directory traversal attacks, in which a crafted path reaches outside the area that the server meant to share.

5. **Encode binary data properly.** This is also a MUST. Binary contents travel base64-encoded in the `blob` field:

```json
{
  "uri": "file:///example.png",
  "mimeType": "image/png",
  "blob": "base64-encoded-data"
}
```

6. **Control who can reach what.** Two further measures are recommended at the SHOULD level. Sensitive resources SHOULD have access controls, and the server SHOULD check resource permissions before it carries out an operation.

Steps 3, 4 and 5 are mandatory for a conforming server, step 6 is recommended, and the XDG label in step 2 is optional.